Local errors, in the Model Context Protocol (MCP) specification 2026-07-28, are errors purely local to an implementation, such as a request timeout raised inside an SDK. The specification does not currently assign codes to them. An implementation that surfaces them in JSON-RPC-shaped structures should ensure they cannot be mistaken for errors received from the peer. Future versions may define standard codes for common local error conditions in the reserved sub-range, `-32020` to `-32099`.